**Two dates in a session resource request**

Two different dates show up in the headers of the example calls that fetch a Managed Agents session resource. The date `2026-10-21` is the whole value of `anthropic-version`. The date `2026-04-01` is the ending of the beta value, sent as `anthropic-beta: managed-agents-2026-04-01`. All three curl examples for Get Session Resource, a beta endpoint of the Claude API, send these headers together.